**Stable prefixes and cache reads in Claude prompt caching**

A stable prefix is the opening part of a prompt that stays identical from one Claude API request to the next, and prompt caching produces reads only when the cache breakpoint sits at its end. Putting `cache_control` anywhere in a prompt is safe. Placement still decides whether it helps: a breakpoint on a block that differs every time, such as a timestamp or the user's arbitrary input, writes a fresh entry on each request and never gets a hit. The marker belongs before the first block that varies.